A public link to a Claude chat lets anyone who holds the link view the chat snapshot, which is the shared copy of the conversation. Access follows the link, not a list of named people. Claude has a different option, sharing a chat with specific people, which invites only chosen individuals by email. Public sharing isn't available to users on Team and Enterprise plans.